# AWS and Google Cloud buckets in `anthropic_beta_external_storages`

The Anthropic Terraform provider's `anthropic_beta_external_storages` data source (public beta) lists External Storage entries, and each entry describes its bucket in a read-only `provider_config` attribute. That attribute has one nested block per cloud, `aws` and `gcp`, each with three fields.

| | `provider_config.aws` | `provider_config.gcp` |
|---|---|---|
| Account or project | `account_id`, the 12-digit ID of the AWS account that owns the bucket | `project_number`, the number of the Google Cloud project that holds the bucket |
| Name | `bucket_name`, without `s3://` | `bucket_name`, without `gs://` |
| Location | `region`, the bucket's AWS region | `region`, the bucket's Google Cloud region |

Both blocks use the names `bucket_name` and `region`. They differ in the field that identifies the account or project.

Two attributes outside `provider_config` also depend on the cloud.

The first is `id`. An External Storage ID normally starts with `estrg_`. Through Claude Platform on AWS, however, storage whose `provider_config.type` is `aws` uses its bucket ARN as its ID. The form is `arn:<partition>:s3:::<bucket_name>`, and `<partition>` is the partition of the bucket's region. Both conditions are part of the exception: access through Claude Platform on AWS, and the `aws` type.

The second is `setup_template_version`. It reports the version of Anthropic's setup template whose IAM role names the storage was found to use at activation. The value is null whenever no version was recorded, as happens for storage that is not on S3 and for storage that has not yet been activated.